**Questions and Answers: Executives, Quiet Contacts and Channel Formats in Common Room's compose-outreach Skill**

These answers come from the outreach formats guide in the compose-outreach skill of Common Room, a partner-built plugin in Anthropic's knowledge-work-plugins repository.

**How should outreach to an executive sound?**
It should be formal, concise and outcome-focused. The guide's approach is to "Lead with business impact, not product".

**What would a call to an executive contain?**
It would have the same parts as any call script in the guide. The Opening states the caller's name and company and references the specific hook, the signal behind the call, immediately. The Value Bridge explains why the call is worth the prospect's time right now and ties this to a concrete outcome. The Ask is single, specific and low-friction, for example "Do you have 15 minutes to explore if that's relevant?" With an executive, the outcome named would be a matter of business impact.

**What changes when a contact has gone dark?**
The guide calls this re-engagement and sets a casual, low-pressure tone. The message stays short, acknowledges the gap and ends with an easy ask.

**How is a LinkedIn message put together?**
It opens with a personal acknowledgment of what the sender noticed about the recipient. One brief sentence follows on why the sender reached out. The message closes with a soft invitation to connect or respond, such as the guide's "Open to a quick chat?"

**How do the endings differ between a call and a LinkedIn message?**
A call closes on one specific request, such as 15 minutes of the prospect's time. A LinkedIn message closes more loosely, inviting the person to connect or reply.